**Q: Zoho Books connector, month-end-prep skill: what ID do the calls need, and where does it come from?**

`organization_id`. According to the Zoho Books reference of the month-end-prep skill, part of Anthropic's Small Business plugin, every call to the Zoho Books connector takes this parameter. The skill tells Claude to fetch it a single time and reuse it for the rest of the close rather than looking it up again. Two tools supply it. One is `list_organizations`. The other is `get_organization`, which also returns the organisation's locale fields. Once obtained, the same value accompanies later reads such as `list_invoices`, `list_expenses` and `list_bank_accounts`.